# Five mistaken beliefs about `ant` CLI credentials

Each of these assumptions about Claude Platform's `ant` command-line tool leads to a confusing result.

**"`setx` ran without errors, so this window has my key."** On Windows, `setx ANTHROPIC_API_KEY "sk-ant-api03-..."` saves the key, and the change reaches `ant` only after you open a new terminal.

**"My Anthropic API key is how I reach Claude on Google Cloud."** Claude Models on Google Cloud (Anthropic managed) uses Google Application Default Credentials in place of an API key or `ant auth login`. A key can get in the way, since it can take precedence over the Google Cloud settings. So can an authentication token, a configuration profile or Anthropic's federation variables.

**"Custom headers always go out as written."** In the latest `ant`, a request made with `--profile` (which selects a named, stored sign-in) discards `Authorization` and `X-Api-Key` lines from `ANTHROPIC_CUSTOM_HEADERS`. It disregards `ANTHROPIC_API_KEY` and `ANTHROPIC_AUTH_TOKEN` too. The exception is a command that has a key or token piped to it.

**"A bad profile name falls back to my exported key."** That depends on how the name is given. In the latest version, with nothing piped in, `--profile` fails on a profile that doesn't exist, and on one that is signed out with no federation settings. A nonexistent name in `ANTHROPIC_PROFILE` fails too, except when `ANTHROPIC_API_KEY` or `ANTHROPIC_AUTH_TOKEN` is set.

**"There's no way to see what the CLI chose."** `ant auth status` names the selected source: API key environment variable, OAuth sign-in, federation, Google Cloud or profile. Its output also includes the active profile, the workspace that the active token is scoped to, and the configuration directory paths.